The harness-integrity gate is a check inside `runner-scaffold.mjs`, the Claude API skill's eval runner template, that blocks execution until a person has approved the harness. Its visible effect is that the first run exits with code 2. The block lifts after the user runs the script once with the `--approve-harness` flag. An AI agent that is building the eval must leave that flag alone, since passing it is the human user's decision.